To have Claude Code remember across sessions that you accept paying for a Fable model with usage credits, give the answer at the terminal or in VS Code while signed in with `/login`. An answer sent from your device covers just the session it was given in. That route works through Remote Control: it must be connected to an interactive terminal session running Claude Code v2.1.323 or later, and it applies to the mid-session Fable usage-credits consent prompt.